# Worked Example: A Long Claude Code Session on a Max Plan

Priya subscribes to Max, signed in to Claude Code through `/login`, and is refactoring a service.

She submits a long prompt, and at first the line beside the spinner shows no token count. That is expected, since the count stays hidden until output starts arriving. When it appears, her long prompt hasn't inflated it. The count leaves out everything Claude Code sends to the model, including the prompt, the conversation history and other context. It grows with Claude's streamed text, tool calls and thinking, and with the output of a subagent running in the foreground.

Later Claude Code compacts the conversation, and the count resets. It does the same when her next turn begins. When she shrinks the terminal, the number vanishes because the row is too narrow to fit it. It would be hidden in screen reader mode as well.

In the afternoon she reaches her plan's usage limit. Usage credits would let her continue past it, so she runs:

```text
/usage-credits
```

For Pro, Max and Ultra subscribers this opens **Settings > Usage** on claude.ai in the browser. In the **Usage credits** section she turns credits on and checks her credit balance, this month's spend and her monthly spend limit. A Team or Enterprise member with billing access would land on **Organization settings > Usage** instead.

A week later she hits her spend limit with credits remaining. She runs `/rate-limit-options` in the terminal, which on Pro, Max and Ultra plans lets her raise or remove that limit.